Twelve short entries, one for each month, make up the planting calendar in a gardening app. Its developer wants answers that refer back to individual months and needs the request shape in Python.

A custom content document in the Claude API's citations feature does this. It is a `document` block whose `source` has `"type": "content"` and a `content` list of blocks. It sits in the user message next to a text block that holds the question. The `context` string describes the document and is not cited from.

```python
import anthropic

client = anthropic.Anthropic()

response = client.messages.create(
    model="claude-opus-5-6",
    max_tokens=1024,
    messages=[{
        "role": "user",
        "content": [
            {
                "type": "document",
                "source": {
                    "type": "content",
                    "content": [
                        {"type": "text", "text": "March: sow peas."},
                        {"type": "text", "text": "April: plant potatoes."},
                    ],
                },
                "title": "Planting Calendar",
                "context": "Monthly garden tasks",
                "citations": {"enabled": True},
            },
            {"type": "text", "text": "When do potatoes go in?"},
        ],
    }],
)
print(response)
```

Each month's block is one citable chunk, because the API does not split it further.